Sofia is designing a live coaching chat for sales reps. Sessions run long enough that old turns must be condensed, but a rep in the middle of a customer call can't sit through an unusually slow reply while that happens.

Background compaction on the Claude API suits her case. Compaction writes a summary of earlier turns that takes their place, and writing it takes time. With a token threshold as the trigger, the request that crosses the threshold produces the summary before answering, so the user waits. With on-demand compaction, a separate request returns the summary. If Sofia sends that request in the background, no turn waits for the summary at all.

Her app watches the prompt size and sends the separate request once it passes a chosen point. The Claude Cookbook's latency example starts background compaction once the prompt passes 50K tokens.